**Say Claude writes a script with one bash tool call and wants to run it in the next. Do I need to pass the file along somehow?**

Nothing has to be passed along, provided your application runs both commands in the same live bash process, which is how the Claude API bash tool is meant to be implemented. A file that one command creates is still there for the following command. The same holds for the working directory and for environment variables that were set earlier. For example, these two inputs work in sequence:

```json
{"command": "echo 'print(1 + 1)' > add.py"}
```

```json
{"command": "python add.py"}
```

The second command finds `add.py` in the directory where the first one wrote it. A session restart is different: it discards the working directory, environment variables and running processes.